**Five iterations of the Agent Skills optimization loop**

The optimization loop for an Agent Skill's `description` (evaluate on train and validation queries, identify train failures, revise) usually needs no more than five iterations. If performance is not improving, the description may not be the cause. The issue can lie with the eval queries, the labeled prompts used for testing, which may be too easy, too hard, or poorly labeled.